The `x-should-retry` response header, whose value is `true` or `false`, controls the retry decision in the Anthropic TypeScript SDK. When a Claude API response includes it, the SDK follows the header instead of looking at the status code. A second header, `retry-after`, governs timing: the SDK waits as long as it says before the next attempt, or else it applies a short exponential backoff.